Crypto.com, a plugin in the Claude marketplace that supplies real-time data on cryptocurrency tokens, lists nine tools. Five of the names begin with a lowercase letter and four with a capital, exactly as the listing writes them:

```
get_trades
get_mark_price
get_instruments
get_instrument
get_index_price
Get_candlestick
Get_tickers
Get_ticker
Get_book
```

Two of the names appear in both a plural and a singular form: `get_instruments` alongside `get_instrument`, and `Get_tickers` alongside `Get_ticker`.